**Effort in the `/model` picker**

Claude Code's `/model` picker includes an effort slider that you move with the left and right arrow keys while selecting a model. The level you choose starts with your next message at the latest. Before then, Claude can keep working at the old level, even if the model itself has changed. Your pick also yields to any source that outranks it: while something such as the `CLAUDE_CODE_EFFORT_LEVEL` environment variable applies, Claude works at that source's level.